**Q: My understanding is that Dazzer only saves things to its memory once a task is completely done. Correct?**

Not quite. A finished task is only one of the moments for capture. The Dazzer plugin, listed in the Claude plugin marketplace, has a skill named capturing-what-settles that says when work goes into the Dazzer memory, which you and your team's AI tools read from and save to. Capture happens at each boundary where a decision settles, a fact settles, a correction settles, or a task finishes. A decision reached partway through a job is therefore a capture point too. The skill covers confirming what is already recorded as well as saving what is new.